# Questions and Answers: Reading an MCP Server's Output as Claude Would

The MCP Inspector is a testing tool that shows developers the tool list and results that an MCP server would give Claude.

**What should I look for in the list of tools?**
Make sure none of the tools you wrote is missing, and that each description says plainly what the tool does. Names and descriptions are what Claude reads to decide which tool to call.

**How can I tell that a call succeeded?**
The result contains `"isError": false`.

**Why does my data appear twice in the result?**
The MCP Python SDK puts it in two fields. `structuredContent` carries the JSON, and `content` carries the identical JSON as text, because some apps read only `content`.

**Why would I cause a failure on purpose?**
A failed call sends Claude an error message, and you want to see that message first. On a room booking server, passing `tomorrow` as the `day` input yields an error saying that `day` should be a valid date. Booking a nonexistent room 7 yields the developers' own text, "No room has the ID 7". In both cases the message states the cause.

**The Inspector shows "Connection closed" and no result. Where do I look?**
Check the command that starts the MCP server. A typo there produces this message.

**Does the Inspector connect with the same MCP version as Claude Code?**
Not always. MCP versions carry dates as names, and the Inspector defaults to 2025-11-25. Recent Claude Code releases ask every server for the next version, 2026-07-28, and use it when the server supports it. Adding `--protocol-era modern` to the Inspector command tests that newer version.